# Access control in the Managed Agents MCP server (TypeScript)

The MCP server quickstart at `managed-agents/mcp-server-typescript` in anthropics/claude-quickstarts exposes the Claude Managed Agents Sessions API as tools that a model calls. The server acts with its own Anthropic credentials, and those credentials can see every agent and every session in the workspace.

With no allowlist, whoever holds the server's bearer token inherits that whole view. `list_agents` enumerates the agents, and `get_agent` returns their full system prompts and tool configs. `create_session` runs any of them on the bill of the server's owner. Any `session_id` that the caller learns or guesses can be read, messaged, interrupted or archived.

The allowlist is the environment variable `ALLOWED_AGENT_IDS`, and setting it changes each tool's reach:

- `list_agents` fetches exactly the named agents and nothing else.
- `get_agent` and `create_session` refuse any other `agent_id`.
- A tool that takes a `session_id` retrieves the session first and refuses unless that session's agent is on the list. The check comes before the send, interrupt, archive or stream.
- The refusal reads "not available through this server" whether or not the ID exists.

One file, `src/scope.ts`, holds the check. Each tool declares a scope when it is registered, and `src/tools.ts` runs the check from that declared scope. If a tool's scope doesn't match its schema, it throws when the server starts.

A further layer works independently of the allowlist. Before any ID reaches the API, the server matches it against `agent_…` / `sesn_…` / `sevt_…`. The IDs come from a model, and this match means that a model-supplied string never becomes a URL path segment unchecked.